A 403 response that starts appearing on Claude Platform after an organization joins a parent organization has a known cause. Keys made before the move no longer have access to the beta Safety Cases API, so a new Console Admin API key has to be created. The replacement does not see further than the old one did. Having a parent organization does not widen its reach, which remains the Safety Cases of the key's own organization.